**Scenario: one PHP worker, three Anthropic clients, three tracing behaviors**

A queue worker written in PHP calls Claude from three places, and each place wants something different from OpenTelemetry. The Anthropic PHP SDK lets every `Anthropic\Client` carry its own setting through the `openTelemetry` constructor argument.

At startup the worker registers a tracer provider, the object that spans are created through. This step comes ahead of any call that should be traced. `$tracerProvider` and `$debugProvider` are `TracerProvider` instances built earlier.

```php
use Anthropic\Client;
use OpenTelemetry\API\Trace\Propagation\TraceContextPropagator;
use OpenTelemetry\SDK\Sdk;

Sdk::builder()
    ->setTracerProvider($tracerProvider)
    ->setPropagator(TraceContextPropagator::getInstance())
    ->buildAndRegisterGlobal();

$jobClient = new Client();

$debugClient = new Client(
    openTelemetry: ['tracerProvider' => $debugProvider, 'traces' => ['contentMode' => 'content']],
);

$quietClient = new Client(openTelemetry: false);
```

**Ordinary jobs** go through `$jobClient`. The chain ended in `buildAndRegisterGlobal()`, so the provider is registered globally and the client is constructed without arguments.

**Prompt debugging** goes through `$debugClient`. The developer wants these spans handled by a provider of their choosing, so that provider is named under `tracerProvider`, directly inside the option array. They also want content recorded, which is the value `'content'` for `contentMode`. That key belongs one level deeper, within `traces`.

**A frequent smoke test** goes through `$quietClient`. Its spans would only clutter the output, so the constructor gets `false` in place of an array. That turns spans off for this one client.

When a fourth use appears, the question to ask is which of these constructor forms matches it: bare, array or `false`.